**Q: New to the Claude API. If I pass tools in a request, does Claude always call one? And can I switch tools off for a single request?**

Passing tools doesn't oblige Claude to call them. The `tool_choice` parameter controls when Claude uses tools, and its default is:

```json
{"type": "auto"}
```

Under `auto`, Claude decides whether to use a tool, so a response may contain tool calls or none at all.

To rule tool use out for a request, set `tool_choice` to:

```json
{"type": "none"}
```

With `none`, Claude cannot use tools. Both values also work on the models that reject forced tool use, such as Claude Opus 5.6 and Claude Fable 5.1, where only the `any` and `tool` types return a 400.